**The `/callback` route in the Zoom plugin's OAuth example**

The `/callback` route in the OAuth example of the Zoom plugin, a partner-built Claude plugin, reads `code` and `state` from `req.query` and compares `state` with the value saved earlier in `req.session.oauthState`. If they differ, it returns HTTP 403 with the message "Invalid state parameter - possible CSRF attack", where CSRF stands for Cross-Site Request Forgery. Only a matching state lets it go on to exchange the authorization code for tokens.

```javascript
app.get('/callback', async (req, res) => {
  const { code, state } = req.query;
  const sessionState = req.session.oauthState;

  if (state !== sessionState) {
    return res.status(403).send('Invalid state parameter - possible CSRF attack');
  }

  delete req.session.oauthState;

  const tokens = await exchangeCodeForToken(code);
  // ...
});
```